A toy manufacturer's script compares status strings directly and reports a conflict: the stored event says one thing and the live result says something longer. In the daily Security posture check on the Claude Compliance API, values are paired, not compared for equality.

Take the control `directory_sync_enabled`:

- Stored Activity Feed activity: `attested`, `accepted_risk`, created at `2026-10-20T15:04:00.220114Z`.
- Security posture endpoint response: `failed_check_accepted_risk`, `state` `in_force`, the same `attested_at`.

Row 1 of the decision table has three conditions for an `attested`, `changed`, or `renewed` activity. The `attested_at` equals the activity's `created_at`, compared as times. The `state` is `in_force`. The `status` pairs with the activity's value, and while the attestation is in effect, `failed_check_accepted_risk` pairs with `accepted_risk`. All three hold here, so the verdict is Match and no action is needed.